On self-hosted Claude Managed Agents, `web_search` and `web_fetch` are a good fit when agents must research a topic or read current documentation. They also let agents brought over from the hosted service hold on to the web access they had. They are the wrong choice if search queries and URLs have to remain under your control. In that case, provide web access through an MCP server of your own.